A paused dynamic workflow run in Claude Managed Agents (beta) is not guaranteed to be there later. Say a developer interrupts a session with `user.interrupt`, steps away, and comes back expecting to resume a run from where it paused. Time spent paused might have counted against the run's lifetime, and the run can have ended in the meantime. Code that handles run endings after an interrupt should be ready for this case, in which the run ends with `timeout_error`.